**Restricting what Claude reads or controls in Claude Duet for Mac**

To hold back Claude's access to apps or folders in Claude Duet for Mac, an organization on Team, or on Enterprise in the private beta, has the setting at Organization settings > Capabilities > Claude Desktop > Computer use, which is off by default. Two approaches that might look suitable are not. A rule for a different tool, such as Read, covers neither folders nor computer use (in beta). Using hooks to restrict these two features isn't supported.